At most 5 future cron occurrences are listed for a scheduled Claude Managed Agents deployment. Pausing the deployment does not clear them: the timestamps then show what would happen if it were unpaused. Archiving does clear them, so a deployment with `archived_at` set has none. In the Anthropic Terraform provider, this list is `schedule.cron.upcoming_runs_at`, read from the `anthropic_beta_deployment` data source.